**Worked example: estimating cost and capacity for `inference_geo: "us"`**

A team on the first-party Claude API is estimating what happens if a workload moves from global routing (`inference_geo: "global"`) to US-only inference (`inference_geo: "us"`). The workload uses Claude Haiku 5.5, and the dollar amounts below are made-up monthly totals at standard rates.

| Category | With `"global"` | With `"us"` |
| --- | --- | --- |
| Input tokens | $200 | $220 |
| Output tokens | $100 | $110 |
| Cache writes | $50 | $55 |
| Cache reads | $10 | $11 |
| Total | $360 | $396 |

Every row grows by the same factor, because on Claude 4.6 and later models the 1.1x multiplier covers all four token categories. Global routing keeps the standard price.

Claude Haiku 5.5 needs one extra step. It charges higher long-context prices for prompts over 100,000 tokens, and the US-only multiplier applies to those higher prices too. For such prompts, the team starts from the long-context price and multiplies that by 1.1.

Capacity follows similar arithmetic for an organization holding a Priority Tier commitment, which is expressed in tokens per minute (TPM). Each token consumed under `"us"` removes 1.1 tokens from the committed TPM, so 100,000 tokens draw down 110,000. Other pricing multipliers, prompt caching among them, affect burndown rates in the same way.

Should the team run work as Claude Managed Agents, an agent whose model configuration pins `inference_geo` to `"us"` has the model requests in its sessions billed at 1.1x as well.